**Four mistaken beliefs about Claude's effort parameter**

On Claude Platform, the effort parameter decides how many tokens Claude spends on a response. One model can therefore be thorough or economical: higher levels use more tokens for more capability, and lower levels surrender some capability for responses that are faster and cheaper. These four beliefs about it are wrong.

*"Effort only matters when thinking is on."* Effort applies to every output token. That covers text and explanations, tool calls with their function arguments, and thinking when thinking is active. The parameter works with thinking or without it, and lowering it also produces fewer, terser tool calls.

*"A low level caps the token count."* Effort is a behavioral signal and not a strict budget. Given a hard enough problem, Claude still thinks at a lower level, only less than it would at a higher one. Where adaptive thinking is available, effort is the recommended control for thinking depth. For a hard ceiling on Claude Fable 5.2 or Claude Mythos 5.2, `max_tokens` limits total output, meaning thinking plus response text, and it should be large at `high` effort and above.

*"Lower effort makes replies shorter on every model."* On Claude Fable 5.2 and Claude Mythos 5.2, effort barely changes reply length. Length and tone are adjusted through the prompt on those models. Their effort level should come from a sweep on your own evals, not from settings carried over from Claude Fable 5.1.

*"Leaving effort out always means `high`."* In the Messages API, Claude Opus 5.6, Claude Opus 5.5, Claude Sonnet 5.6 and Claude Haiku 5.5 default to `medium`. All other models that support effort default to `high`. Passing a model's default level explicitly behaves exactly like omitting the parameter.